`ControlSupervisorStartFailed: Docker supervisor exited before becoming ready` is the error that `on-work.sh`, the script that starts a sandbox for each claimed session in the claude-quickstarts `openshell/` demo, hits under rootless Docker. The script exits 1 about 15s after logging `(creating)`, with `failed to connect to OpenShell server` alongside. Each NVIDIA OpenShell sandbox has a supervisor container that uses host networking and dials the gateway on `127.0.0.1`. Under rootless Docker that address is RootlessKit's loopback rather than the host's, so the supervisor never reaches the gateway. `openshell doctor check` passes anyway.